Anthropic's commercial products and data deletion guidance

Anthropic's commercial products include Claude for Work and the Anthropic API. The data deletion guidance for Claude Team and Enterprise plans is written for this commercial category. It does not cover consumer products such as Claude Free, Pro and Max, or Claude Code when accounts on those plans use it. Deleting data sent via the API is explained further in its own article.